**`builtinBrowserSignInCodesEnabled` in Claude Desktop on third-party (3P)**

`builtinBrowserSignInCodesEnabled` lets Claude look for a one-time sign-in code in the user's connected apps, such as email, and offer it on the secure sign-in form, the form through which Claude Desktop enters a password or code on a site. It needs Claude Desktop on third-party (3P) version 20.10192.0 or later. Update devices first, since earlier versions don't recognize the key, then set it beside `builtinBrowserEnabled`:

```json
{
  "builtinBrowserEnabled": true,
  "builtinBrowserSignInCodesEnabled": true
}
```

A found code is part of the conversation, so it goes to the inference provider and stays in the history on the device. Organizations on the Enterprise Admin Console don't set this key.